The `attorney-assist` skill of the LegalZoom plugin, listed in the Claude plugin marketplace, does four things when connecting a user to an attorney. It verifies the user's plan entitlements, matches the user with the right legal specialty, and compiles relevant documentation. It also displays real-time attorney availability, with named professionals and specific time slots. The skill requires a LegalZoom Business Attorney Plan.